A brand change can surface in chat before anyone records it in a formal document, and recent messages may reveal such a shift. That is one reason given for searching Slack in the discover-brand skill of Brand Voice, the Tribe AI plugin for Claude Cowork. When the skill triages its sources into tiers, Slack content is placed in the tier named CONVERSATIONAL, because it is conversational in kind.